An integrations developer is retiring one of her team's tool servers and wants to find out which agents are connected to it. Her first attempt to read a server's name straight from the entry used the wrong path.

In the `anthropic_beta_agents` data source of the Anthropic Terraform provider, each agent's MCP servers appear in the `items.mcp_servers` attributes list, and the details sit one level down. Every entry has a nested `url` attribute, which holds two read-only Strings: the server's `name` and its `url`. The name is at `url.name` and the address is at `url.url`. The inner `url` string is marked Sensitive, while `name` is not, so she lists servers by name:

```hcl
data "anthropic_beta_agents" "all" {}

output "mcp_server_names" {
  value = {
    for a in data.anthropic_beta_agents.all.items :
    a.id => [for s in a.mcp_servers : s.url.name]
  }
}
```